# Briefing: encryption keys and user profiles on `anthropic_beta_workspace`

Two arguments of the `anthropic_beta_workspace` resource, in the public-beta Anthropic Terraform provider, are permanent once set.

**`external_key_id`.** This is the ID of a customer-managed encryption key (CMEK) configuration, created with the External Keys API. Data stored for the workspace is encrypted with the referenced key, and CMEK must be enabled for the organization. The field is write-once, so an attached key can be neither detached nor replaced. Rotation happens on the underlying key in your cloud KMS, and `external_key_id` does not change.

**On Claude Platform on AWS.** For an AWS KMS key, the value is the key's ARN. Your organization's own key must be a single-Region key in the same Region as the workspace. If the key is outside the workspace's AWS account, the only way to attach it is by updating an active workspace. That platform validates the key against the workspace at attachment, so a key-policy problem comes back as an error on that request.

**`user_profile_id`.** Once a user profile is attached, every inference request through the workspace must name it, and the API rejects a request that names none or a different one. The profile can't be replaced or removed later, and it can't be deleted until every workspace that has it is archived.

**The link between them.** A workspace and its key must have the same user profile, or both have none.

**In Terraform.** A plan that changes either value after it is set fails. To use another value, create a second `anthropic_beta_workspace` resource and move over to it. A value not known until apply passes the plan, but the apply fails if it proves different, leaving the workspace as it is.